Three questions help tell whether an Admin API call in a Claude Console organization may need an access token instead of an API key. Does it change who has access, like `POST /v1/organizations/invites`? Does it change where data is stored or how it's protected, like `POST /v1/organizations/external_keys`? Does it affect the organization's protection or monitoring, like `POST /v1/organizations/ip_allowlist`? These match the three groups of sensitive actions: people and access, storage and encryption, and security and monitoring. Their default credential is an `org:admin` access token; only the user profile `data_controls` request takes a different scope.